**Q: My MCP server is called `my.tools` in my Claude Code config. How do I write that name when I type one of its prompts as `/mcp__...`?**

Swap the dot for an underscore. When you run an MCP prompt in Claude Code with the `/mcp__servername__promptname` form, replace every character in the server name other than an ASCII letter, digit, underscore, or hyphen with `_`. For a server named `my.tools` with a prompt named `summarize`, you would type:

```text
/mcp__my_tools__summarize
```

Hyphens are allowed, so a server named `core-tools` keeps its name unchanged in the command. Typing `/` shows the commands available to you, including MCP prompts.